**Q: How do I make the Notion API create a page at the very top of my workspace, not under anything else?**

You can't do that through the API. The Notion API reference in the notion-api skill of Anthropic's claude-tag-plugins repository lists a `workspace` parent for top-level objects and marks it read-only:

```json
{"type": "workspace", "workspace": true}
```

That value in an object's `parent` field tells you the object is top-level, but creating objects at the workspace level isn't possible via the API. With `POST /pages`, the `parent` is either a `data_source_id`, which makes the page a database row, or a `page_id`, which makes it a sub-page of an existing page.